**Questions and answers: access to usage and cost data across Claude platforms**

*Which credential calls the Usage and Cost Analytics API (beta) in a Claude Console organization?*
Either an Admin API key or an `org:admin` OAuth token works for `/v1/organizations/analytics/usage` and `/v1/organizations/analytics/cost`.

*What does Claude Enterprise use?*
It uses a key with the `read:analytics` scope.

*How does Claude Platform on AWS authorize the calls?*
Authorization comes from two IAM actions, `ListAccountUsage` and `ListAccountCost`. A request sees only the workspaces in the region of the endpoint it was sent to.

*What about Claude Models on Google Cloud (Anthropic managed)?*
Send requests to the organization-level base URL. `/usage` needs the `usageAnalytics.list` permission and `/cost` needs `costAnalytics.list`.

*Must I set a beta header myself?*
With curl, yes. Include `anthropic-beta: analytics-usage-cost-2026-08-24` each time, and pass `--globoff` for the `[]` in parameter names. The SDKs and the `ant` CLI add the header and retrieve later pages for you. The PHP SDK does the paging through `pagingEachItem()` and the Ruby SDK through `auto_paging_each`.

*Can every platform read data from 2025?*
No. Dates before 2026-01-01, or more than 456 days back, call for the legacy Admin API reports, which have no date floor. Console organizations have `GET /v1/organizations/usage_report/messages` and `GET /v1/organizations/cost_report`. The Google Cloud platform has just the first, and the AWS platform has neither.

*Do the older Claude Enterprise reports reach further back?*
They do not. The legacy `usage_report`, `cost_report`, `user_usage_report` and `user_cost_report` under `/v1/organizations/analytics/` match the new endpoints: nothing before 2026-01-01, a 456-day lookback and a data delay of 4 to 24 hours, which also rules them out for same-day reads.